Three times this month, help-desk analyst Kofi has had the same ticket: an employee retypes the API key, everything works, and days later the warning about an unreadable key returns.

This loop happens in Claude Desktop on third-party (3P) when a user enters the key again while secure storage (Keychain on macOS, DPAPI on Windows, GNOME Keyring or KWallet on Linux) isn't available. The app saves the key unencrypted and uses it after a restart. At the next launch where secure storage is available, the app encrypts the key, so a later launch without secure storage shows **Claude can’t read your saved key** again.

Retyping therefore doesn't end the cycle. When secure storage was merely unavailable at launch, Kofi should have the employee restart the app once it is available. A key that managed configuration delivers can't become unreadable this way.